A supply-chain planner has its working model consult a second model on hard calls. The developer upgraded the working model to Claude Fable 5.2, left the consultant on Claude Fable 5.1, and now requests return a 400 `invalid_request_error`.

The advisor tool, which is in beta, requires the advisor (the model consulted) to be at least as capable as the executor (the model doing the work). A Claude Fable 5.2 or Claude Mythos 5.2 executor therefore accepts only Claude Fable 5.2 or Claude Mythos 5.2 as advisor. Every other choice is rejected for these executors, including Claude Fable 5.1 and Claude Mythos 5.1.

Set `model` in the advisor tool definition to `claude-fable-5-2` or `claude-mythos-5-2`, and do it in new conversations. The same requirement covers a Claude Managed Agents agent that has an advisor: when the agent's model changes, update that advisor's `model` to one of those two IDs.